The "Now find your own loops" exercise in Claude Academy's AI Fluency for Creative Work has learners examine four points about a collaboration of theirs. They find where they run the inner loop (describing, evaluating, refining) and where it breaks down. They find where the outer loop (handover decisions and responsibilities) operates. They consider how the two loops interact in their practice. If they compared a human collaboration with an AI one, they also identify what the human did that they had to do themselves.